A product lead wants a summary of repository activity produced each morning without anyone typing a comment. The Claude Code GitHub Action handles this through its inputs, which are the `with:` keys of the `anthropics/claude-code-action` step.

Two optional inputs matter here. `prompt` gives Claude its instructions, as plain text or as a skill invocation such as `/skill-name`. When `prompt` is omitted, Claude responds to the trigger phrase instead, which defaults to `@claude`. `claude_args` passes CLI arguments to Claude Code.

```yaml
- uses: anthropics/claude-code-action@v1
  with:
    anthropic_api_key: ${{ secrets.ANTHROPIC_API_KEY }}
    prompt: "Generate a summary of yesterday's commits and open issues in ${{ github.repository }}"
    claude_args: |
      --model claude-opus-5-5
      --allowedTools "mcp__github__list_commits,mcp__github__list_issues"
```

Placed in a workflow with a `schedule` trigger, this step runs the prompt on `claude-opus-5-5` with two GitHub MCP tools allowed.